**Can someone deliberately skip review with pr-review-crew?**

Someone determined to avoid review can get past the approval check in Anthropic's pr-review-crew quickstart, a crew of Claude agents that reviews pull requests, when two conditions hold: GitHub's own required-approval count is 0, and the required check takes GitHub Actions as its source. The quickstart's CI README says so directly, describing the protection as one against honest mistakes rather than intent. The check in question is named `review-crew / people`.